Multiplying out each result row's `model` × `usage` is the fallback way to price an eval hill-climb on a Claude app, used when the full report viewer is not on disk. When the viewer is present, no manual calculation is needed because it derives the figure itself. Both routes in `/claude-api hillclimb` arrive at the same field, `cost_usd`, which supplies the two cost columns of the per-round status table: `$/run` and `spend`.